Tomás has picked up an eviction matter pending in a neighboring county's court, not the court where his clinic usually appears. Since it is the same state, he assumes the AI-assisted draft's caption and deadlines still hold.

That assumption is unsafe. A draft from the draft skill of the legal-clinic plugin, in Anthropic's claude-for-legal repository, assumes the state, court and local rules set in the clinic's configuration file, CLAUDE.md. The skill warns that caption format, service requirements, page limits, filing windows and substantive rules vary materially across jurisdictions, and even between courts in the same state.

For a matter in a different court or a different state, the skill's instruction is to confirm with the supervisor before relying on any format, deadline or argument in the draft. Tomás should raise the change of court with his supervisor first.